`composer require "anthropic-ai/sdk"` is the command that upgrades Anthropic's PHP SDK to version 1.0.0, the first PHP version to use Claude API version `2026-10-21`:

```bash
composer require "anthropic-ai/sdk"
```

It is needed because `composer update`, run alone, stays within the version constraint the project already has. A PHP integration moving from API version `2023-06-01` should use the `require` command for this upgrade.